**When element references go stale in the Claude browser toolset**

Navigation or a major re-render of the page makes an element reference stale in the Claude Messages API's browser toolset, and each reference is also scoped to the tab that produced it. References such as "ref_7" are returned by earlier `read_page` or `find` results. These limits matter for `form_input`, the action that sets a form element's value, because it points at the element by reference. Its `target` carries `type: "ref"` plus the `ref` string, a shape named `BrowserRefTarget`.

```
BrowserRefTarget object
  type: "ref"
  ref: string
```